**The `mcpServers` subagent field**

`mcpServers` is a frontmatter field in a Claude Code subagent file. It gives the subagent access to MCP (Model Context Protocol) servers that the main conversation doesn't have available. The field holds a list, and every entry takes one of two forms: an inline server definition written out in the file, or a string naming an MCP server already configured in your session. A string entry looks like this:

```yaml
mcpServers:
  - github
```